Migrating an old accounting codebase takes an automated coding agent hundreds of steps. The developer has tried two setups. The smartest model plans well but costs too much across so much output, while a quicker model is affordable but drifts off course. Her workaround is a script that pauses the quick model now and then and asks the smarter one for direction.

The advisor tool on the Claude API, which launched in beta on April 9, 2026, was built for this pattern. It paired a faster executor model, which did the work, with a higher-intelligence advisor model, which gave strategic guidance in the middle of generation. Long-horizon agentic workloads got close to the quality of the advisor working alone, while most tokens were generated at executor-model rates.

To use it, she had to include the beta header `advisor-tool-2026-03-01` in her requests.